**Why would an admin watch how many skills or projects are in use in Claude Enterprise?**

That figure shows whether work is compounding into workflows that other members reuse. "Skills and/or projects in use" is a depth signal, one of the measures of how much members rely on Claude rather than how many of them use it. When the number is low, the place to look is your governance posture, and the question is whether it lets transformative work spread. As with the other Claude Enterprise adoption signals, a low reading directs you to an area to examine and doesn't prove that governance is the cause.